A Vertex AI setup of the Claude add-ins for Excel, PowerPoint, Word and Outlook can split its traffic in two. Google sign-in and token refresh for each user reach `accounts.google.com` and `oauth2.googleapis.com` as usual. Model requests, still in Vertex AI format, skip `https://<region>-aiplatform.googleapis.com/v1/...` and reach a gateway run by the organization, at its base URL followed by this path:

```
/projects/<project>/locations/<region>/publishers/anthropic/models/<model>:rawPredict
```

The ending becomes `:streamRawPredict` when the response is streamed. The manifest parameter that holds the base URL and produces this routing is `gcp_base_url`.